**Handover note to the engineer inheriting our Files API integration**

You are taking over the service that stores product manuals with the Claude Files API and references them by `file_id` in Messages requests. Four things will shape your first month.

First, you will find `anthropic-beta: files-api-2025-04-14` in our requests. The Files API has left beta and the header is unnecessary now, but it is not an emergency. Requests that send it still succeed and still return the beta response shapes. Migration is optional, so pick a time that suits you.

Second, the product team regularly asks to "just fix a typo" in a stored manual or to rename one. Neither is possible, because a file cannot be modified or renamed after upload, and its expiration cannot be changed either. Upload the corrected manual, point our records at the new `file_id`, and delete the old file.

Third, watch the size. One file can be at most 500 MB, and the whole organization shares 1 TB. Superseded manuals that nobody deleted still take up space. A file uploaded with an expiration is released from the quota once it passes its `expires_at` timestamp.

Fourth, someone once proposed letting the browser send a `file_id` along with the user's question. We declined, and you should too. A file is scoped to the workspace where it was uploaded, not to a user or a conversation, and any request in that workspace can reference it. File IDs from untrusted sources must never be accepted, so the server looks them up itself.